The head of a research group hopes to try a new setting with her team alone and switch it off later if it doesn't suit them. She takes the idea to the Primary Owner of their HIPAA-ready Claude Enterprise organization.

The setting in question is the HIPAA configuration, which brings Claude Code and Claude Cowork running locally on members' own computers under Anthropic's business associate agreement (BAA). Anthropic states two limits that rule out her plan. The configuration applies to the whole organization, so it can't serve as a trial for one group. The Primary Owner, who is the person that applies it, can't remove it afterward.

The Primary Owner should settle the decision for the entire organization before applying it. The configuration becomes available only after the organization asks its Anthropic account team for it.